**Q: Our service listens on 8443. I allowed its host on a Claude Tag Bundle without mentioning ports. Is it covered, and can I pass null to open all ports?**

No on both counts. With the Claude API's beta Create Bundle Domain endpoint, `POST /v1/organizations/claude_tag/bundles/{bundle_id}/domains`, the optional `match.ports` field defaults to `[443]` for an allow rule, so port 8443 falls outside your rule. The field also cannot be null for an allow, which means you list the port numbers that you need.

Block rules behave differently: there `ports` defaults to null, and null covers every port.

This Bundle Domain, the network rule for sessions that can use the Bundle, allows both ports:

```json
{
  "action": {"type": "allow"},
  "match": {"hosts": ["example.com"], "ports": [443, 8443]}
}
```